**Q: Cowork built-in browser: which plans, which operating systems?**

Anthropic's announcement of August 26, 2026 said that Claude Cowork's built-in browser, the browser that Claude opens for itself when a task needs a website, was rolling out over the coming week to Pro, Max, Ultra, and Team plans. The rollout was in the Claude desktop app on macOS, Windows, and Linux (in beta). Enterprise plans followed a different path: the browser was available to them on the day of the announcement, with admins able to turn it on for their organization.